While reviewing logs from the Anthropic gateway that her company hosts, an operations analyst notices a pattern. A request that asks for a token count fails with status `501`, and a billed model request that no developer remembers making follows it.

This matches how Claude Code behaves on a Claude apps gateway, Anthropic's self-hosted gateway. When token counting returns `501`, Claude Code can respond by sending a billed model request to get the count. It sends that request in two kinds of session:

* Sessions signed in through `/login`
* Claude Desktop sessions, when the gateway policy has `code` settings

To explain the charges, the analyst checks whether the affected sessions fall into either group. The general rule for LLM gateways is different: token-counting endpoints are optional, and when a gateway omits them Claude Code estimates context usage from character counts.